Requests whose `query_source` is `agent_summary` in Claude Code's API request event are the ones that write progress summaries for subagents, for example "Running auth module tests". They can be stopped while the subagents keep working. On v2.1.318 or later, set `CLAUDE_CODE_DISABLE_AGENT_PROGRESS_SUMMARIES` to `1`. Agent SDK apps are affected as well: even with `agentProgressSummaries` passed as `true`, the variable wins, and subagents' `task_progress` events arrive lacking the `summary` field.

```json
{
  "env": {
    "CLAUDE_CODE_DISABLE_AGENT_PROGRESS_SUMMARIES": "1"
  }
}
```